# Troubleshooting: Claude still shows separate Chat and Cowork options

**Symptom.** You open Claude expecting the unified Claude experience, in which chat and Claude Cowork share one conversation, but the message box offers both a **Chat** option and a **Cowork** option.

**What it means.** The message box is the test. When both options appear there, the unified experience hasn't been enabled for your account yet.

**"But my colleague on the same plan has it."** That can happen. Two accounts on an identical plan can differ in whether they have the unified experience. On Enterprise plans there is a further factor: access can also depend on your role.

**What to do on a Team or Enterprise plan.** Ask an Owner of your organization whether **Chat and Cowork unified** is turned on for you. These two plans have the unified experience only where that is the case.

**What to do on a Pro, Max, or Ultra plan.** There is nothing to switch on, because these plans have no setting for it.

**How to keep working in the meantime.** Carry on using chat and Cowork as two separate options until your account gets the unified experience. This separate setup is labeled Cowork (Legacy). To start a Cowork session there, follow the guide Get started with Cowork (Legacy). If you manage an organization, the relevant guide is Manage Cowork on Team and Enterprise plans (Legacy).